# Questions from a Teammate Joining a Shared Claude Project

*A project in the Claude apps is a workspace with its own chats, uploaded knowledge and instructions for Claude.*

**Which plans let colleagues share projects?**
Claude for Work plans do, meaning Team and Enterprise. On those plans a project can be shared with other members of the same organization.

**Why would a team share one?**
Everyone benefits from the same context. A brand team, for instance, can load voice and tone guidelines into a project, and anyone at the company can then use it to write like a marketer.

**How will I know that a project has been shared with me?**
An email notification arrives when someone shares it. Afterward, look in the "Shared with Me" tab, where projects from other people are collected.

**I can chat, but I can't change the instructions. Is something wrong?**
That matches the "Can view" permission. It lets you see the project contents, access the knowledge and chat with Claude, but it does not allow changes.

**What would let me update the knowledge base?**
The "Can edit" permission. Members at that level can update knowledge, modify instructions, manage members and actively contribute to the project.

**Can several of us work in the project?**
Yes. Multiple members can add documents, start chats and collaborate in the same project environment, within the limits of each person's permission.

**How can teammates pick up from a conversation I had with Claude?**
Make that chat public. Teammates can then view it and build on what you did.